# Reference sheet: which chain feeds which page in Claude for Manufacturing

In the Claude for Manufacturing plugin, each numbered chain has a `Command center:` line that names the page its run feeds. There are four such command-center pages, and the shared file `command-center.md` defines their shape a single time so that five skills do not invent five versions.

**Sales.** Chain 1 feeds it at quote release. It carries commercial performance for the period, with the intake record and the quote attached to the run.

**Quality.** Chain 2 and the quality half of Chain 5 feed it. It is a live dashboard named the Quality Register, written by the `ncr-writeup` and `root-cause-capa` skills. It lists open corrective actions and carries the NCR (the nonconformance write-up) and the 8D report by reference.

**Operations.** Chain 3 feeds it nightly, and Chain 4 feeds it on a breakdown. It holds the morning numbers, the downtime log, exceptions and the maintenance picture. Although two chains feed it, only Chain 3 publishes the live dashboard. Chain 4 offers the page in the conversation, and so does `daily-production-report` when it is run alone. The reason given is that "two pages showing the same numbers is how a meeting ends up arguing about which is right."

**Supply Chain.** The sourcing half of Chain 5 feeds it with the supplier signal and the sourcing package.

Chain 5 appears under both Quality and Supply Chain because one of its runs produces two pages. The corrective action record goes to Quality and the supplier signal goes to Supply Chain. These are separate artifacts for separate audiences, not one page divided into two sections.